**video_mgmt_channels:read and video_mgmt_channels:read:admin**

`video_mgmt_channels:read` and `video_mgmt_channels:read:admin` are Zoom classic OAuth scopes, both described as "View video channels information". The classic scopes reference in the Zoom plugin (Anthropic's `knowledge-work-plugins` repository) associates each of them with the same five APIs: List channels, Get channel details, List channel permissions, List channel videos and List channel playlists. They belong to the Zoom Video Management category.